**First step for migrating Claude's customer-owned storage from one Google Cloud Storage bucket to another?**

Talk to your Anthropic account team before you move. Anthropic limits the number of buckets, so for customer-owned storage on Google Cloud Storage with Enterprise Frontier Safeguards (EFS, in beta), switching to a new bucket starts with that conversation.

The same limit affects a related move. An organization on an Amazon S3 bucket that wants to switch to a Google Cloud Storage bucket should also talk to its Anthropic account team, for the same reason.